`client.beta.sessions.threads.events.list` is the Python SDK method that returns one thread's events in a Claude Managed Agents (beta) multiagent session, and it maps to `GET /v1/sessions/{sid}/threads/{tid}/events`.

```python
events = client.beta.sessions.threads.events.list(thread_id, session_id=session_id)
```

It matters because the session-level stream, known as the primary thread, is condensed. That stream holds the coordinator agent's trace, thread status transitions and messages passed between threads, but it leaves out some of the tool calls that subagents make. Passing a subagent's thread ID to this method returns that subagent's own events.